Separate teams of analysts and designers give accountability, but passing requirements from one to the other is slow and loses information. The alternative is one prompted session in which Claude reads an accepted `intent.md` proto-spec and writes `spec.md`, covering both requirements and design, while following brand, security, compliance and UX policies encoded as the organization's skills and marking any areas of concern. Both the critique and the alternative come from the Design stage, the second in Anthropic's AI-native SDLC playbook.